**Q: Which Claude Code setting controls how long it waits for a stream to start sending anything at all?**

That is `CLAUDE_STREAM_FIRST_BYTE_TIMEOUT_MS`, the deadline in milliseconds for the first response byte of a streaming request. It is unset by default, in which case Claude Code picks the deadline itself, and it requires v2.1.242 or later. A two-minute deadline looks like this:

```bash
export CLAUDE_STREAM_FIRST_BYTE_TIMEOUT_MS=120000
```

On connections where this first-byte deadline runs, Claude Code aborts a request that gets no response headers by the deadline and re-sends it within the retry budget. If the deadline fires for a re-send too, the turn ends with `No response from API`. With `CLAUDE_CODE_RETRY_WATCHDOG` set, Claude Code keeps re-sending within the budget instead.